**Q: I heard there's some way to get Verisk's underwriting material inside Claude. What is it, and can anybody use it?**

You are thinking of Verisk Underwriting Intelligence, a plugin listed in the Claude marketplace. It brings select Verisk underwriting content, insights, workflows and functionality into Claude, and you work with that material through a conversational experience. Two limits are built into the listing's description. First, the plugin is for authorized customers, so it is not offered to every Claude user. Second, the listing says "select" content and functionality, which means the plugin carries a chosen portion of Verisk's underwriting offering and does not claim to bring all of it into Claude.